Zoom Commerce account management has three granular OAuth scopes in the Zoom plugin's `granular-scopes.md` reference, part of Anthropic's knowledge-work-plugins repository. `zoom_commerce:read:account:admin` covers two endpoints: listing the accounts associated with a Zoom Partner/Sub-Reseller by account type, and getting account details for a partner, subreseller or end customer. `zoom_commerce:write:sub_account:admin` creates an end customer account. `zoom_commerce:update:account:admin` adds contacts to an existing end customer or to one's own account.